**Q: We'd love for people to build their own skills in Claude Enterprise, but I don't want everyone blasting them out to the whole company. Can I split those up?**

Yes. Custom roles on the Claude Enterprise plan treat creating and sharing as separate capabilities:

- **Create skills**: create or upload custom skills.
- **Share skills and plugins with org members**: share with specific people in your organization.
- **Share skills with the full organization**: share skills with everyone in your organization at once.
- **Share skills and plugins with groups**: share with a group in your organization.

For your case, grant Create skills and whichever narrower sharing options you want, and leave out Share skills with the full organization. A member set to "Custom" has a capability if any of their custom roles grants it, so check all the roles involved.